# Questions and answers: which Zoom classic scope lists this API?

These answers follow the classic OAuth scopes reference that ships in the oauth skill of the Zoom plugin for Claude, in `partner-built/zoom-plugin` of the `anthropics/knowledge-work-plugins` repository. The reference names each scope and the APIs associated with it.

**Which scope tags Zoom Rooms?**
Tagging falls under `room:write:admin`. It creates, edits and deletes tags, assigns them to a Zoom Room or to rooms by location ID, and un-assigns them from a room.

**Can the same scope reorganize locations?**
Yes. `room:write:admin` adds and deletes locations and updates location settings, the location profile and the location structure. Change a Zoom Room's location and Change the assigned parent location are listed there too.

**Where do device profiles belong?**
Creating, getting, updating and deleting a device profile are all associated with `room:write:admin`.

**Does `scheduler:read:admin` list more APIs than `scheduler:read`?**
It does not. Both are described as "View scheduler" and share one set of APIs. They list and get schedules, scheduled events and availability. They also get a scheduled event attendee, a user and a routing response, and they include List team.

**Is scheduler analytics a read operation?**
Report analytics is associated with `scheduler:read` and `scheduler:read:admin`.

**What does `contact_center_sms:write:admin` cover?**
This scope sits in the SMS category with the description "send sms", and Send an SMS is its only associated API.